An admin who has just saved Atlassian Cloud credentials for Claude Tag will want to know whether Claude can actually reach the site. The check is a small read: pick one issue from Jira or one page from Confluence, give Claude its key or URL, and ask for it to be fetched. Two conditions apply to where you ask. The channel must be one in which the connector is on, and the thread should be new. That request is the verification step for the **Jira & Confluence** connector.